Before any plugin archive can be fetched from the Claude Enterprise Plugins API, the caller needs a concrete `pluginver_` ID for the `.../versions/{version}/content` path. The plugin object offers two: `served_version_id` and `latest_version_id`. A third route is to read a single version with a shortcut that stands for the `latest_version_id` version at request time. That shortcut works for reading the version but not for downloading its files, and it is the word `latest`, as in `GET /v1/organizations/plugins/{plugin_id}/versions/latest`.